**Above-grid extension: how a tier ends up there**

The above-grid extension is the place outside a Claude model × effort grid for a tier judged not cost-plausible. The cost-plausibility screen sends a tier there only on overdetermined evidence, with two conditions holding together. First, no projection within the documented error band brings the tier's low-effort cell in under the medium-effort cell of the next tier down. Second, no measured or reported token-economy evidence (signs that the tier spends fewer tokens per task) suggests it closes that gap in the workload's regime.